**Chords and key sequences in the Claude beta browser toolset**

Two separators express keyboard input in the browser toolset of the Claude beta Messages API. Writing "cmd+shift+p" or "ctrl+a" joins modifiers to a key with "+", producing a chord. Writing "Backspace Backspace Delete" uses spaces so that the presses happen one after another. Familiar key names work too, including "Escape", "Tab", "Return" and "BackSpace". This syntax belongs to the action named `key`.